Each morning, a small publisher's IT administrator logs in under his own name so that a catalogue sync job can reach the company's Model Context Protocol (MCP) server. He wants the job to have an identity of its own and stop borrowing his.

The MCP OAuth Client Credentials extension is built for this. Under it, the client authenticates with application-level credentials, which belong to the program, in place of delegated user credentials, which a person grants. Those application credentials take one of two forms: a client ID with a secret, or a signed JWT (JSON Web Token) assertion. The sync job proves its identity directly to the authorization server, the service that hands out tokens. The authorization server then issues an access token with no browser redirect and no user interaction, which ends the administrator's morning login.